Three Claude Code messages trace back to one cause for developers signed in to an Enterprise Admin Console organization. `claude mcp add` rejects a local server with `not allowed by enterprise policy`, `/mcp` shows `limited by your admin`, or Claude Code says `Your organization blocks MCP servers that run on this computer`. Each of them indicates that the console setting **Allow local MCP servers** is off.